The founder of a podcast-transcription service wants a record of Anthropic employees viewing content from any of the company's Claude API workspaces. He spends an afternoon searching for a self-serve way to get it across the whole company.

Enabling Access Transparency for a whole organization is a request to Anthropic, in three steps:

1. Contact the Anthropic account representative to request Access Transparency.
2. Anthropic confirms that the organization meets the eligibility criteria and enables the capability at the organization level.
3. Receive events through the Compliance API, where `anthropic_access` activities appear in the existing Activity Feed under the existing Compliance Access Key.

Once Anthropic enables it for the organization, it covers all workspaces. If the Compliance API is off, he turns it on and creates a key to receive the events.